While testing a carrier's back-office demo, an operations lead types "That's fine — apply it" under a drafted retention campaign, and nothing is applied. She suspects a bug. It is the default behavior of the telecom example (ACME Mobile) in Anthropic's anthropics/commerce-agents repository.

In that example's merchant portal, a change is staged first and shown on a preview card. By default, the preview card's button is what applies it, so an approval typed in chat does not. She can click the button on the card and the change goes through.

If she wants a chat approval to be enough, there is a setting for it:

```bash
MERCHANT_REQUIRE_HOST_APPROVAL=0
```

With `MERCHANT_REQUIRE_HOST_APPROVAL=0`, an approval given in chat applies the staged change.